Returning from a week in which its alert URL was switched off, a satellite-imagery reseller wants to know whether the storage buckets it connected to Anthropic are fine. Events skipped for a disabled endpoint won't arrive later.

For customer-owned storage, the catch-up on organization webhook events (beta, Claude API) starts by listing the buckets, then reads two fields on each bucket that Anthropic's daily check covers.

If `status.last_checked_at` is more than 2 days old, tell your Anthropic account team. This field stops moving when the check reaches no result.

If `status.healthy` is `false`, act as though the storage event had arrived. Tell the account team at once, one time per failure, since sealed Safety Data that doesn't reach the bucket might be lost. Follow the steps for a bucket that stops working, then get the bucket again about a day after `status.last_checked_at`.